Images returned by MCP tools can vanish silently when a second model takes over a refused Claude API request, although the MCP connector itself remains available, along with the advisor tool and server tools. Context editing and compaction continue as well, except that a declined summary gets no fallback. The second model also goes without the first one's prompt cache, since caches are per model, and replies without the preserved thinking blocks it's unable to read. These are the handover rules of server-side fallback, the beta enabled by `fallbacks`.